A developer on a retail analytics product logs whether each tool call came from Claude directly or from a script in the sandbox. His filter looks for `code_execution_20260521`, the code execution version his requests declare, and it never matches.

In a Claude API response, the `tool_use` block includes a `caller` field that identifies which caller called the tool, so that is the right field to read. The mismatch comes from the tag. With programmatic tool calling, where code in the code execution sandbox calls tools, response blocks always tag the caller as `code_execution_20260120`, regardless of which version the request declared.

He changes the filter to look for `code_execution_20260120`. It then catches sandbox-originated calls whether the request declares `code_execution_20260120` or `code_execution_20260521`, so one check covers both versions.